A publisher's rights manager discovers a full copy of a cookbook on a site hosted in Europe. She assumes the removal notice she uses at home in the United States will work there too.

The `/ip-legal:takedown` skill, in the ip-legal plugin of Anthropic's anthropics/claude-for-legal repository, addresses this before any drafting. DMCA §512 is US federal law. The skill tells Claude to raise a flag first if the service provider, the content or the infringer sits outside US jurisdiction. An EU DSA (Digital Services Act) notice, a UK OSA (Online Safety Act) notice or a local-regime instrument may be needed instead of a DMCA notice, or in addition to one.

The skill's reason is that other regimes differ materially in required elements, counter-notice mechanics and liability for misuse. When she runs `/ip-legal:takedown --send`, the foreign host is something to settle before the notice is drafted.